**How do I detect from a bash script that Claude Code invoked my Agent Skill?**

Run the query with JSON output and look for a `Skill` tool call that names your skill. This example function does that with `jq`:

```bash
SKILL_NAME="my-skill"

check_triggered() {
  local query="$1"
  claude -p "$query" --output-format json 2>/dev/null \
    | jq -e --arg skill "$SKILL_NAME" \
      'any(.messages[].content[]; .type == "tool_use" and .name == "Skill" and .input.skill == $skill)' \
      > /dev/null 2>&1
}
```

The function should return 0 (success) when the skill was invoked and 1 otherwise, which lets a loop count triggers with `check_triggered "$query" && triggers=$((triggers + 1))`. Both the `claude` invocation and the detection logic are specific to Claude Code. With any other agent client, replace them with whatever that client provides, keeping the same return convention.